The effort setting, which controls how thoroughly Claude works before answering, is the thing to try lowering before moving to an older or smaller model to avoid usage limits in Claude Chat or Cowork. A frontier model running at medium or low effort often outperforms an older model running at high or maximum effort. This holds often, though not in every case.